The Verification Portal application that opens from a vendor's link, used to ask Anthropic for zero data retention or Enterprise Frontier Safeguards (beta) on Claude requests, collects identity, legal and financial details. The applicant provides a government ID and a selfie if their identity isn't yet verified in the portal. Legal supplies the legal name and addresses, the registration country, number, and date, and the majority owner with any record of ownership. Finance supplies at least one publicly available figure with its source: revenue, valuation, funding raised, or number of employees.